`skills/pdf/REFERENCE.md` is a file in the PDF skill of Anthropic's anthropics/skills GitHub repository, where a skill is a folder of instructions, scripts and resources that Claude loads dynamically for specialized tasks. The file is titled "PDF Processing Advanced Reference". It holds advanced PDF processing features, detailed examples and additional libraries that the skill's main instructions do not cover. Among those libraries are pypdfium2 for Python and two JavaScript libraries, pdf-lib and pdfjs-dist.